# Prompt review: two Claude Tag messages, revised

Claude Tag takes GitHub requests as Slack messages and works on repositories an admin granted for the channel. These two drafts came up for review.

**Draft 1**

```text
@Claude fix the CSV export docs.
```

*Comment: no repository.* A Claude Tag session starts with no repositories checked out and clones one when the request names it, so the name goes in the first message.

*Comment: no definition of done.* Outdated docs are a good handoff, as are an old config key name or a lagging dependency, because they are small and well understood. Stating what counts as finished lets the session check its own work.

```text
@Claude in acme/data-pipeline, the CSV export docs still describe the old date format. Update them to match the code and open a draft PR. Done means CI is green and the PR links back here.
```

The change returns as a draft pull request linked to the thread.

**Draft 2**

```text
@Claude subscribe to PR #519 in acme/data-pipeline and tag me on every update.
```

*Comment: the subscription is fine.* A teammate opened #519, and Claude can follow a person's pull request just as it follows its own. Because it reads workflow runs and logs, it can report whether checks passed or failed.

*Comment: too many notifications.* Ask for a tag only on failure:

```text
@Claude subscribe to PR #519 in acme/data-pipeline, the schema migration. When CI finishes or a review arrives, post here, and tag me if anything failed.
```

Passing runs now post to the thread without notifying you. The subscription is standing work that you can list or cancel later.